**If I connect my work email, can Claude read everyone's mail?**

*Slightly nervous question: my account is part of the company's email system. Would linking it to Claude open up my coworkers' messages, or the CEO's?*

No. Through a connector, which is the link between Claude and an outside service, Claude can access only the data that you yourself have access to. Connect your work email and Claude reaches your own inbox. Your CEO's inbox stays out of reach.

The rule is that Claude sees what you see, and it applies to connected services generally, not just email. Within your own data, what Claude can do further depends on the connector and the permissions you granted it.